Running `/model` does not move a resumed subagent to another model if that subagent was launched without one; it keeps the model it began on. Permission handling on resume follows the session too: when a sibling's message wakes a subagent, the session's permission settings apply, so it might prompt, or be refused if no one is there to answer. Both rules came with Claude Code 2.1.327.